# Questions and answers for first-time Claude Cookbooks authors

*These answers reflect CONTRIBUTING.md in the anthropics/claude-cookbooks repository.*

**Can one notebook cover several techniques?**
The best practices ask for one concept per notebook, supported by clear explanations and comments. Expected outputs belong in the notebook as markdown cells.

**What testing is expected of the author?**
A notebook should run from top to bottom without errors. It should also include error handling and keep its example API calls to minimal tokens.

**Does a notebook that uses Managed Agents need anything special?**
Yes. Every call that creates an agent should carry metadata naming the cookbook, which lets the maintainers see which cookbooks people run:

```python
agent = client.beta.agents.create(
    name="cookbook-data-analyst",
    metadata={"anthropic_cookbook": "claude-cookbooks/data-analyst-agent"},
    ...
)
```

**Must the tag be repeated when a session is created?**
No. A session inherits the tag from its agent, so `sessions.create` needs nothing.

**How are commit messages written?**
The repository uses conventional commits, a format of `<type>(<scope>): <subject>`. Eight types are defined: `feat` for a new feature, `fix` for a bug fix, `docs` for documentation, `style` for formatting, `refactor` for code restructuring, `test` for tests, `chore` for maintenance and `ci` for CI/CD changes. The repository gives these examples:

```bash
git commit -m "feat(skills): add text-to-sql notebook"
git commit -m "fix(api): use environment variable for API key"
git commit -m "docs(readme): update installation instructions"
```